A developer at a publishing house is writing a script that walks through a Notion page and converts each piece of content to HTML. She wants to know which fields she can count on finding in every piece, whatever kind of content it holds.

The Notion API reference in the notion-api skill of Anthropic's claude-tag-plugins repository gives the common shape. Notion calls each piece a block, and every block has `object: "block"`, `id`, `type`, `has_children`, `created_time` and `last_edited_time`. The content itself sits under a key named after the block's `type`. A block whose `type` is `paragraph` keeps its payload under `paragraph`, and a `code` block keeps it under `code`.

Her script can therefore read `type`, look up the key of that name, and fetch `GET /blocks/{id}/children` whenever `has_children` is true.